Secret plugin settings are values that a plugin in Claude Desktop on third-party (3P) asks the user for and marks as sensitive, an API key being one example. A value entered in **Code** is saved in Claude Code's own credential store. On Linux, and on Windows by default, that store is an unencrypted file. On macOS it is the login keychain, with the same file used if the keychain rejects the write.